**Is top-level `usage` the sum of all attempts after a fallback?**

*Experienced Claude API user, new to the server-side fallback beta. Can I keep reading only `usage.input_tokens`?*

You would miss the declined attempt. Take a request that `claude-fable-5` refuses and `claude-opus-4-8` answers. The top-level `usage` reports 412 input and 264 output tokens, which match the fallback attempt. The 535 input tokens of the refused attempt are visible only in `usage.iterations`.

That array has a `message` entry for each model that declined, followed by a `fallback_message` entry:

```json
{
  "type": "message",
  "model": "claude-fable-5",
  "input_tokens": 535,
  "output_tokens": 0,
  "cache_read_input_tokens": 0,
  "cache_creation_input_tokens": 0
}
```

The `fallback_message` entry has the same fields. An attempt that runs server tools produces more than one entry, so entries and models don't always pair one to one.